**One request, step by step, through the Prior Authorization Review Skill**

This sequence follows a prior authorization (PA) request through the Prior Authorization Review Skill in Anthropic's Claude for Healthcare plugin. The first five steps belong to Subskill 1 (Intake & Assessment), and the last two belong to Subskill 2 (Decision & Notification).

**Intake.** The skill collects the request details: member, service, provider, and clinical documentation.

**Validation and policy search.** Provider credentials are validated through the NPI MCP Connector. ICD-10 codes are validated as a batch through the ICD-10 MCP Connector, while CPT/HCPCS codes are validated by WebFetch to the CMS Fee Schedule. The CMS Coverage MCP Connector is used to search coverage policies.

**Clinical assessment.** The skill extracts structured clinical data from the documentation, maps that evidence to policy criteria, and performs a medical necessity assessment.

**Recommendation.** It generates a recommendation of APPROVE or PEND and saves the consolidated assessment in `waypoints/assessment.json`.

**First human review.** The payer's professional reviews the AI recommendation and its supporting evidence before proceeding to the decision phase.

**Decision.** Subskill 2 loads the assessment and presents the recommendation for human review. The professional must explicitly confirm, reject, or override it, and no decision is finalized without that human action.

**Follow-through.** An approved request receives an authorization number, and a pended request receives documentation requests. The skill creates the provider notification letter and documents a complete audit trail.